**We're about to start accessibility testing on our web app. I've heard BrowserStack's Claude plugin has dedicated tools for that, including something for auth configuration. Is that true?**

It is. The BrowserStack plugin in the Claude marketplace lists four tools with accessibility in their names. Two are `accessibilityExpert` and `fetchAccessibilityIssues`. The other two are the auth configuration pair you heard about: `createAccessibilityAuthConfig` and `getAccessibilityAuthConfig`, one named for creating a config and one for getting it. The plugin's listing also includes accessibility checks among the tasks it says can be run from plain English prompts, alongside visual checks.